`readMcpResource(serverName, uri)` is an alpha method on the `Query` object that `query()` returns in the TypeScript Agent SDK. It reads one MCP Apps `ui://` resource from a connected MCP server so that the application can render a tool's widget. The promise resolves with an `SDKControlMcpReadResourceResponse`. Using it requires TypeScript Agent SDK v0.3.280 or later.

```typescript
readMcpResource(serverName: string, uri: string): Promise<SDKControlMcpReadResourceResponse>;
```